Touch targets in an MCP App running in Claude on mobile should measure at least 44 x 44pt, the minimum given by the Apple HIG and Material guidelines. Interactive elements need enough spacing between them to prevent mis-taps. Larger, thumb-friendly buttons are preferred to small text links, and primary actions belong in the lower portion of the screen, where a thumb reaches naturally.